# Decision guide: which MCP Inspector web client tab answers your question?

The MCP Inspector web client splits an MCP server's features across tabs. Start from the question you need answered.

**Does my tool accept the right input and return the right output?** Use Tools. A selected tool displays its description and annotations, and its input schema becomes a form. After **Execute Tool**, the result renders underneath with native handling of images, embedded resources and structured content. The Inspector distinguishes two protocol eras, legacy and modern, and only modern-era servers add excluded tools, mirrored `Mcp-Param-*` headers and distinct `-32602` error panels to this screen.

**How does the tool behave under many simultaneous calls?** Stay in Tools and press **Load test**, next to **Execute Tool**. It sends repeated, concurrent calls of the tool or of a scenario you paste, uses the tab's own connection, and ends with a latency and error-rate summary.

**What data does the server expose?** Use Resources, which lists resources and resource templates along with MIME types and descriptions. Selecting one reads its content. **Subscribe** is offered only when the server supports subscriptions, and subscriptions work differently in each era.

**Does my prompt expand into the messages I meant?** Use Prompts. It lists the prompt templates and their arguments, and it renders the generated messages for the values you supply. No quicker check of a prompt's output exists.

**Which events does the server emit?** Use Events, which inspects the Events extension, `io.modelcontextprotocol/events`. Two conditions must hold for this tab to appear: the server declares the extension, and the connection is modern-era. On a legacy connection the client never sends `events/*` requests, so the tab stays hidden.